**Confirming which model answered**

*Asked:* How do I prove that my eval numbers come from the Claude model I requested?

*Answered:* Look at the response, since the request only records what you asked for. Start with a smoke case (one quick trial run), read the `model` field from the Claude API response, and confirm that it matches. After that, assert the match on every call in the eval.

One difference is acceptable: documented alias-to-snapshot resolution, where the alias you sent comes back as the snapshot it resolves to. Anything beyond that, for example a provider fallback or a capacity reroute, should fail the attempt loudly. A served-model mismatch is logged in the `errors.jsonl` sidecar as a failure class and kept out of `results.jsonl`.